**Finding out whose marketplace it is**

Daniel manages a translation bureau's tools and sees several plugin marketplaces with similar names. He wants to ask the right colleague about each one, so he needs to know who owns it.

Every item from the `anthropic_beta_plugin_marketplaces` data source, in the Anthropic Terraform provider (public beta), has a read-only `owner` attribute. It identifies the organization, or the member whose personal plugin marketplace it is. `owner` has two nested objects. `organization` stands for a marketplace the organization owns and has no attributes listed. `user` stands for one member's personal marketplace, and its `user_id` is that member's User ID.

```hcl
data "anthropic_beta_plugin_marketplaces" "personal" {
  owner_type = "user"
}

output "owners" {
  value = { for m in data.anthropic_beta_plugin_marketplaces.personal.items :
    m.id => m.owner.user.user_id }
}
```

Setting `owner_type` to `user` limits the list to members' personal marketplaces.